**Mentioning Claude in a Grid shared channel with no paired workspace**

On Slack Enterprise Grid, a channel can be shared across several workspaces. If not one of those workspaces is paired (linked) with a Claude organization yet, Claude Tag doesn't use its usual single-workspace wording, "This workspace isn't set up for Claude Tag yet." A mention in such a channel instead gets this text: "None of the Slack workspaces this channel is shared with is set up for Claude Tag yet. A workspace admin can set one up here."